Web search works in the same Claude API request as structured outputs on Claude Opus 5.6 and Claude Sonnet 5.6. Claude can search and then return JSON held to the requested schema, but that JSON carries no citations. This differs from asking for the citations feature together with structured outputs, a combination that is incompatible and returns a 400 error.